If an ASC 606 intake sheet from Claude Cowork must follow the team's format down to column order, names and dropdown values, place a filled example sheet in the folder Claude works from, and Claude copies those conventions exactly. If reviewers need to trace a value back to its contract clause, ask for the clause reference by adding this line to the contract to ledger prompt: "cite the section number for each extracted field".